**One handler for sessions with and without async tools**

A shared worker may receive Claude Managed Agents (beta) sessions that other services created, some set up like this in Python and some without the last argument:

```python
session = client.beta.sessions.create(
    agent=agent.id,
    environment_id=environment.id,
    async_tools={"type": "enabled"},
)
```

To pick the right way of answering calls, the worker reads `async_tools` from the session response (`asyncTools` in Java and PHP, `AsyncTools` in C# and Go). Its parser should tolerate a field or a `type` (`Type` in C# and Go) that it doesn't recognize.